**monday DB**

monday DB is what monday.com invested in alongside its agent layer as it turned its platform into an agent-first product. The purpose of the investment was to let the company's data infrastructure support the volume, speed, and complexity of agents operating across an organization. monday.com's team cites it under the lesson that capability needs infrastructure to match, published by Anthropic on August 20, 2026.